The Square plugin in the Claude marketplace lists three tools on its page:

- `get_service_info`
- `get_type_info`
- `make_api_request`

Two of the names begin with `get_`, and the third, `make_api_request`, begins with `make_`. These are the only entries under the "Tools" heading of the listing, which presents Square as a plugin to search and manage transaction, merchant, and payment data.